**I'm trying the branding assistant demo with the preview cards. If none of the cards suit me, am I stuck picking one? And what gets sent back, the whole mockup?**

You have two ways to answer in the Claude Agent SDK's AskUserQuestion HTML previews demo. Click a card to pick that option, or type a free-text answer in the input below the cards when nothing fits.

What travels back is small: the browser sends the label to the server over WebSocket, not the rendered HTML. The server uses it to answer the pending call to `AskUserQuestion`, the tool Claude uses to ask clarifying questions, and the run carries on from there.